**Comparison: Token Handling in Zoom S2S OAuth and User OAuth**

Zoom's Server-to-Server (S2S) OAuth and User OAuth sit on opposite sides of a line drawn in the OAuth guide of the Zoom plugin, a partner-built Claude plugin in anthropics/knowledge-work-plugins. Two-legged flows involve no user, and the app acts on its own; S2S OAuth shares that category with the Chatbot flow. Three-legged flows require a user to authorize the app; User OAuth shares that category with Device Flow.

| | S2S OAuth | User OAuth |
|---|---|---|
| Type | Two-legged | Three-legged |
| Access token lifetime | 1 hour | 1 hour |
| Refresh token | None | Lifetime varies |

Access tokens last equally long in both flows, so the difference appears at expiry. An S2S backend has no refresh token and simply asks for a new access token; the guide recommends caching the token with a TTL, a time-to-live value. A User OAuth app receives a refresh token whose lifetime varies. According to the guide, about 90 days is common for some user-based flows, and that figure should be treated as changeable behavior.

S2S OAuth is intended for backend automation on your own Zoom account, where account-wide API access is needed and no end user interacts. It runs on an Account ID, a Client ID and a Client Secret. The guide credits it with three strengths: it is simple, with no redirect URIs or user interaction; it is secure, because credentials are stored server-side only; and it is account-wide, with a single token for all account operations. Its listed caveat is the missing refresh token.